Finding search terms that convert and cutting what drains budget are two related jobs in retail advertising. One Claude marketplace listing says its agent does the first by harvesting converting terms from the search term report, and the second by pruning budget-draining negative keywords and ASINs. The same agent is said to build targeting by product and by category and to cover keyword research and match types. That listing belongs to the plugin Adspirer Retail Media Ads.